**Public keys without public discovery**

An identity provider may expose its signing key set (JWKS) to the internet while keeping its discovery document internal, or it may serve no discovery document at all. Workload Identity Federation on Claude Platform handles both cases by downloading the keys from an address you name. The `issuer_url` is then never contacted and is only compared as text against `iss` in the JWT. Set the issuer's `jwks` field to the `explicit_url` mode:

```json
{ "type": "explicit_url", "url": "https://..." }
```